**`show_cleared_reads` in the Claude Cookbook**

`show_cleared_reads` is a Python helper in the Claude Cookbook's context engineering notebook that shows which file reads left the context after tool-result clearing. It reconstructs the order of tool uses and marks as cleared any read outside the surviving window of the last `keep` tool uses. Only the boundary of the last clearing event is considered. If clearing fires multiple times, files that were cleared and then re-read may be misclassified.

```python
def show_cleared_reads(result: SessionResult, keep: int):
```